**Too many names to add one by one**

Every week another coworker asks Aisha, an operations analyst, for access to the reporting setup she created in Claude, and she keeps adding names by hand. She would like anyone at the company to be able to install it.

Her setup is a Claude plugin, a package of skills, connectors and sub-agents. On Team and Enterprise plans, a member can publish a plugin they uploaded or created in Customize to the organization's library, so anyone in the organization can install it. She opens the plugin in Customize > Plugins and clicks "Publish to org."

The choice changes who is in charge. Sharing gives a plugin to specific people or groups, and the creator keeps control of it. Publishing hands the plugin to the organization, which manages it once it's published.